Common issues and best-practice violations in Claude Code hook scripts can be found by linting, either one file at a time or several in a single command. The plugin-dev toolkit's hook-development skill offers `hook-linter.sh` for this purpose, with the usage `./hook-linter.sh <hook-script.sh> [hook-script2.sh ...]`. Both forms are shown in its documented examples:

```bash
# Lint single script
./hook-linter.sh ../examples/validate-write.sh

# Lint multiple scripts
./hook-linter.sh ../examples/*.sh
```